**Who counts among "organizations with restricted changes"?**

"Organizations with restricted changes" is the Claude Tag API's term for organizations whose Bundle changes are limited, and some of them can't add plugins to a Claude Tag Bundle through the API. Organizations that store data outside the US are included. A Bundle gives Claude tools in attached Slack channels and workspaces and can load plugins into Claude's sessions. For these organizations, removing a plugin deserves extra care, since they might be unable to add any removed plugin back. The API is in beta and limited to Claude Enterprise organizations.